Tomás manages operations for an online furniture store. He already receives plenty of reports, and his complaint is that a report ends where the work begins: someone still has to decide which problem is losing money, fix it in the right tool, and repeat the steps next time. He wants to know whether a Claude plugin can do more than describe the data.

According to its marketplace listing, the Noibu plugin for Claude, which is built for ecommerce, is meant to "go beyond analysis." The listing names three things that users can do. They can surface what is costing them revenue, take action across their stack (the set of tools the store runs on), and build workflows to automate work end-to-end. The plugin connects Claude to session, error and conversion data through Noibu, and to marketing, support and commerce platforms. Those three uses line up with the steps Tomás handles by hand.